A fifth-grade teacher has students working below, at and above grade level on fractions. She worries that three versions of a worksheet will turn into three different lessons, so that the class can no longer discuss the same problems together.

The `k12-lesson-differentiation` skill, in the GitHub repository anthropics/k12-teacher-skills, adapts an existing lesson into tiered versions. It writes one file, `differentiation.json`, whose `documents` array holds the teacher plan and the three tier documents (`worksheet_group_a`, `worksheet_group_b` and `worksheet_group_c`). Those three tier documents differ only in their scaffolding blocks and their extension blocks. This follows the skill's rule R6: same context, same core tasks across tiers. On her three worksheets the setting and the core problems match, and what changes is the support placed before a task and the extension work.